**Step 0 and Step 0.5 in `/claude-api hillclimb`: same check twice?**

No, they answer different questions, and both are hard prerequisites. Hill-climbing improves a Claude-powered app by repeatedly changing it and rerunning a fixed eval. Step 0 confirms that a runnable eval exists: a command that exercises the app on fixed prompts and prints a score. Step 0.5 proves that this eval can be climbed, by ruling out a harness that reports misleading numbers. An eval can pass the first and fail the second. For instance, the script may run cleanly while a tool that the score depends on never appears in the agent's tool list.